**Questions and answers on Skill 8 (Integration and Synthesis)**

These answers concern Skill 8 of the scientific-problem-selection skill, which ships in the Bio-Research plugin for life science researchers.

*How is the work organized?*
There are four phases. The researcher gathers the outputs of the earlier skills, creates a narrative arc, prepares communication formats and then writes an integration document.

*Does Skill 8 simply repeat the earlier skills?*
Its first key principle is "Integration, Not Duplication", under which each skill output serves a purpose in the whole. A second, "Story Over Catalog", asks the researcher to communicate choices, not just facts.

*What does the written summary in Phase 3 look like?*
It fits on one page at about 250-300 words and could be used as an abstract or summary. The first of four paragraphs gives the setting and problem in 2-3 sentences. The second and longest explains the approach and its novelty in 3-4 sentences. The third argues in 2-3 sentences why the project will work, citing risk mitigation and the researcher's advantage. The last spends 2-3 sentences on impact and timeline.

*Is the plan finished once it is written?*
No. The "Living Plan" principle says that the plan evolves and should be revisited quarterly.

*What are the remaining principles?*
Four more complete the list of seven. "Passion Matters" holds that authentic enthusiasm is persuasive. "Alignment" means that project, values and career fit together. "Preparation" means that contingencies have been thought through, and "Communication" means that the project can be pitched clearly to anyone.